Mirela, a cell biologist, has three rival explanations for why her knockout line grows slowly. She tests them one at a time by hopping between websites and pasting results into a notebook, and she rarely gets past the first idea before the week ends.

The ToolUniverse MCP integration for Claude fits this kind of work. It gives Claude access to a library of more than 600 vetted scientific tools. With them, Claude can explore a large space of hypotheses, compare competing ones, and iterate through fast-to-slow cycles of analysis.

To get it, Mirela downloads the Claude Desktop App and installs the ToolUniverse desktop extension from inside the app. She can then lay out her three explanations for Claude and ask it to weigh them against each other using the scientific tools.